**Practice scenario: what must be ready before an Azure subscription is linked**

*Situation.* Halvorsen Freight has never created an Anthropic organization. It wants to link an Azure subscription in Anthropic's Verification Portal, where its analysts will use Claude in Microsoft Foundry for internal data analysis. The subscription is new and empty. A manager suggests running a future customer product from the same subscription. Work out what to do, then compare with the answers.

**Can the company use the portal at all?** Yes. Having no Anthropic organization is no obstacle: someone creates a free account in the portal and selects **Company or organization**.

**Is the empty subscription ready?** Not yet. An Azure subscription needs a Claude model deployed in Microsoft Foundry before it can be linked, so the deployment comes first.

**Which values go in the link form?** Two of them. Microsoft Azure is identified by the subscription ID together with the directory (tenant) ID.

**Is the manager's idea acceptable?** No. A company with both internal use and customer use keeps them in separate accounts, so the analysts' subscription stays internal.

**Suppose the person linking can see several Anthropic organizations. What then?** They read the organization name at the bottom of the portal's sidebar and click it to choose another when it is the wrong one. The check belongs before the link, because Halvorsen could neither unlink the subscription nor move it to a different organization without help. Those requests go to the Anthropic account team or Anthropic support.